`view /memories` is the memory tool call that lists an agent's memory directory. In the Claude Cookbook context engineering notebook (published March 20, 2026), it was the research agent's only action on turn 1 of Session 1, and again on turn 1 of the Session 2 run that began with empty memory. Searches and file reads came afterward in both logs. The order matches the system prompt that the Claude API auto-injects for the `memory_20250818` tool, which sets the protocol "always view your memory directory before doing anything else".